**Q: If I hand a monthly package to the portfolio-monitoring skill in anthropics/financial-services, what will the write-up contain?**

The skill, from the valuation-reviewer agent plugin, calls for a concise summary in five parts:

1. A one-paragraph executive summary, modelled on "Company X is tracking [ahead/behind/on] plan..."
2. A KPI (key performance indicator) table with actual vs. budget vs. prior period
3. Red and yellow flags with context
4. Covenant compliance status, if applicable
5. Questions for management

Yellow flags mark results 5-15% below plan, and red flags mark results more than 15% below plan or a covenant breach risk. The covenant part is the only one that the skill makes conditional.